Not every unsuccessful attempt to create a workspace should be retried. When you create one through the Claude Admin API with your own Amazon S3 bucket attached, using the beta Enterprise Frontier Safeguards settings in `inference_data_privacy`, one response means the workspace was in fact created. A script that resends failed requests must leave that case alone. The code to check for is `workspace_created_incomplete`.